`MEMORY.md` is the file from which Claude Code loads auto memory, the notes Claude writes itself based on your corrections and preferences. Two conditions limit the loading. It happens only in sessions that have auto memory turned on, and it covers no more than the first 200 lines or 25KB of the file. CLAUDE.md files, which you write, differ in that they load into every session.